**Q: I've built several LLM-judged evals, and I assumed that extra detail is harmless as long as it doesn't contradict the reference. Did that hold in the Claude Cookbook's RAG guide?**

Usually, but not every time. In the recorded run of the Retrieval Augmented Generation (RAG) guide (July 2, 2024), the judge, Claude 3.5 Sonnet, treated additions inconsistently. It mostly accepted elaboration, such as extra explanation of temperature or Python and TypeScript code examples for setting an API key.

One answer was marked false for an addition. It matched the reference on the multimodal cookbook and the API reference documentation, then added a third point about a developer community. The judge acknowledged that this point did not directly contradict the reference answer, yet it called the claim unverified and chose to be conservative.